**Deciding what messages an MCP server should offer**

Before a developer exposes a set of user and assistant messages from a Model Context Protocol (MCP) server, three questions apply: is the set of high quality, has it been tested well, and does it relate to what this server is for? A server that works with documents, for instance, is a fitting home for formatting instructions. Quality, thorough testing and relevance to the server's purpose are the expectations for every MCP prompt.